# Choosing Among `glob`, `grep`, `edit` and `bash` in Managed Agents

The `agent_toolset_20260401` toolset in Anthropic's beta Managed Agents API offers separate tools for searching, changing files and running commands. The task decides which one fits.

**When the goal is to find files by their paths,** use `glob`. Its `pattern` is a doublestar glob, such as `**/*.go`, and the result is a set of matching paths ordered newest first. An absolute pattern is accepted only if the runner has been configured to allow it.

**When the goal is to find text inside files,** use `grep`. Here `pattern` is a regular expression rather than a glob. The tool looks through file contents and returns matching lines.

**When one passage of a file must change,** use `edit` with `file_path`, `old_string` (the substring to find) and `new_string` (its replacement). The default rule is a unique match: `old_string` must appear exactly once in the file.

**When every copy of a string in that file must change,** use `edit` again and set the optional `replace_all` to true, which lifts the unique-match requirement and replaces each occurrence.

**When a shell command is needed,** use `bash` and put the command in `command`. The tool's inputs `command`, `restart` and `timeout_ms` are all optional, but `command` should be absent only if `restart` is true.

**When a fresh shell is wanted,** call `bash` with `restart=true` and no `command`. Nothing is executed; the persistent runner-side session is rebooted instead, and subsequent calls without `restart` use the new session.